Onboarding for a customer-held bucket under Enterprise Frontier Safeguards (EFS) on Claude Platform ends with four stages in a fixed order. First, the platform company creates a workspace linked to the customer. Second, it briefs the customer on Safety Cases, delayed objects and what Transcripts omit. Third, it sends test requests with the customer's user profile ID through the linked workspace while the customer looks for new objects in the bucket. Real traffic comes last, through that same workspace. The sequence applies to both Amazon S3 and Google Cloud Storage buckets.